For the Community Working Groups of the Model Context Protocol (MCP), SEP-1302 (created 2025-08-05) suggested that five continue under the new group types. The groups enterprise, hosting and ui were to become Interest Groups, which focus on discussion. The groups model-awareness and search-tools (tool-filtering) were to become Working Groups, which produce deliverables. A proposal was to be requested to start enterprise, hosting and model-awareness; no such note was attached to ui or search-tools.